**Q: Where is the page for Claude Tag federated connections, and can any admin add one?**

Open the admin settings sidebar, look under **Claude Tag**, and choose **Federated agent access**. The direct address is `claude.ai/admin-settings/claude-tag/federated-cloud-access`. Federated connections, which let Claude Tag's agent identity prove itself to your systems with a short-lived signed token, are managed on that page.

Not every admin can create one. Connecting a gateway, cloud role, or authorization server takes either an organization Owner or an admin with full Claude Tag management permission. The entry is missing from the navigation for organizations whose compliance configuration excludes federated agent access.